**Q: I'm trying to work out how the day was organized at Code w/ Claude 2026 Tokyo. I assumed you could just walk up to demos and office hours whenever you had a gap. Was that how it worked?**

Only for demos. At Code w/ Claude 2026 Tokyo, demos and office hours both ran all day, but they had different rules. Attendees could drop by for a demo between sessions, while office hours required signing up in advance. The scheduled sessions themselves were divided three ways on the agenda: a Founder stage, a Builder stage and workshops. These could overlap. At 10:00 Japan Standard Time (JST), for instance, a Founder stage session, a Builder stage session and a workshop all started together.